**Exercise: beta or not on September 9, 2025?**

Imagine that you must label each Claude Platform dependency of a project as it stood on September 9, 2025. A beta header is a request header that switches on a beta feature. Decide on each item before reading its answer.

1. *Search result content blocks, which give retrieval applications citations with source attribution, on the Claude API.* They were out of beta. The beta began on July 3, 2025 and needed the header `search-results-2025-06-09`. It ended on August 8 for the Claude API and Vertex AI, and the header stopped being required.

2. *The 1-hour cache duration for prompt caching.* No beta header was needed, because that requirement had been dropped on August 13, 2025.

3. *The 1M token context window in Claude Sonnet 4.* Its August 12, 2025 launch on the Claude API and Amazon Bedrock was announced as beta support. The 1M token window then became available on Vertex AI on August 26.

4. *The PHP SDK.* This was a beta, launched on August 27, 2025 in the GitHub repository `anthropics/anthropic-sdk-php`.

5. *The C# SDK.* It was one day old and also a beta, having launched on September 8, 2025 at `anthropics/anthropic-sdk-csharp`.

A follow-up question tests platform scope: did the August 8 announcement for search result content blocks include Amazon Bedrock? It named only the Claude API and Vertex AI. A later note, dated November 21, 2025, reported that the blocks were available on Amazon Bedrock with no beta header required.